# Bundle Targets in the Claude Tag API

Claude Tag has a set of beta endpoints in the Claude API, located under `/v1/organizations/claude_tag`. Among the objects that these endpoints work with is the Bundle Target, which records a single attachment: one Bundle connected to one Slack channel, or one Bundle connected to one Slack workspace. Those two destinations are the current kinds, and more types of target can be added.

To read one of these attachments, a client calls Get Bundle Target:

```
GET /v1/organizations/claude_tag/bundles/{bundle_id}/targets/{target_id}
```

The path names two objects, and both parameters are strings. First comes `bundle_id`, the Bundle's identifier, recognizable by its `capp_` prefix. Second comes `target_id`, the identifier of the Bundle Target itself, which begins with `btgt_`. Since a Bundle Target points at a Slack destination, it is tempting to put the channel's or workspace's own identifier in that second position, but `target_id` never holds either of those. It identifies the attachment, and the place the Bundle is attached to has a separate identifier.

The response is typed `BetaClaudeTagBundleTarget`. That type is a union with one member for each kind of destination. An attachment to a channel comes back as a `BetaClaudeTagSlackChannelBundleTarget`, while an attachment to a workspace comes back as a `BetaClaudeTagSlackWorkspaceBundleTarget`. A single call returns a single Bundle Target, so any one response takes exactly one of these forms.